**Q: Zoom Video SDK for Windows: what features does it have?**

A: The Zoom plugin's video-sdk/windows skill lists ten key features. Session management covers joining, leaving and managing video sessions. Raw video in YUV I420 format and raw audio in PCM format can each be captured and injected. Screen sharing works for screens or custom content. Cloud recording saves sessions to Zoom cloud, and live streaming sends them to RTMP endpoints. Chat sends and receives messages, while a separate command channel carries custom command messaging. Live transcription provides real-time speech-to-text. The last item is C# support, which the skill describes as full .NET Framework integration.